`connected`, `disconnected` and `not_connected` are the values of `connection_status.type` returned by `GET /v1/user_profiles/{id}` when the call includes `oauth_app_id`, your app's client ID. In Claude Platform OAuth linked billing (beta), each maps to a Claude Console label. `connected` is **Linked**: a connection to your app is active. `disconnected` is **Unlinked**: the profile was linked, and its connections have ended. `not_connected` is **Not linked**: the profile has never been linked to your app.